**Comparison: two signals for one schema failure in Structured Outputs v2**

Structured Outputs v2 is the version of structured outputs that Claude Opus 5.6 and Claude Sonnet 5.6 use. It is a breaking change, because a response from these models is no longer guaranteed by the API to match the schema a developer supplied. A mismatch therefore has to be detected, and Anthropic's changelog entry of Dec 21, 2026 described two different forms in which it could arrive.

| | General behavior | Amazon Bedrock |
|---|---|---|
| Trigger | The response can't match the schema | The response can't match the schema |
| Form of the signal | A stop reason, the value stating why the response ended | An error |
| Exact value | `schema_enforcement_failed` | 400 |
| Status on Dec 21, 2026 | Newly introduced | In place "for now" |

The trigger is identical in both columns, and only the reporting differs. In the general case, a response ends and carries `schema_enforcement_failed` as its stop reason. On Amazon Bedrock, as of the announcement date, a 400 error took the place of that stop reason.

Code that looks only at stop reasons would miss the Bedrock error, and code that looks only for a 400 error would miss the stop reason. Anthropic's entry said that "apps need to handle both."